**Expected `iss` and `aud` values for the JWT library**

The expected `iss` and `aud` are two values that a developer hands to a JWT library when validating an ID token from Sign in with Claude (beta). The issuer, `iss`, must be `https://identity.anthropic.com/users`. The audience, `aud`, must be the app's own client ID, a value such as `clid_01ABcDeFgHiJkLmNoPqRsTuV`. Supplying them matters because many libraries test these claims only when they are told what to expect. The signature and `exp` (which has to be in the future) are different: most libraries check those without extra input.